**Where Claude reasons when the reply is pure JSON**

A reply restricted to JSON has no room for step-by-step working, which raises the question of where Claude can figure out a hard answer. It does so in thinking, and the text block stays limited to the JSON. The Claude API permits this arrangement: thinking works in requests that set `output_config.format`.